Testing a locked-down role for on-call engineers at a parcel-locker company turns up a surprise. The role carries a deny on `aws-external-anthropic:Create*`, `Update*`, and `Delete*`, yet a tester still manages to add an encryption key to the organization's list on Claude Platform on AWS.

That list holds customer-managed encryption key (CMEK) registrations, the record of which AWS KMS key ARNs are registered. Two of its write actions start with verbs that those wildcards miss. `RegisterKey` authorizes `POST /v1/organizations/external_keys`, and `DisableKey` authorizes `DELETE /v1/organizations/external_keys/{id}`. The `DELETE` method makes no difference, because `Delete*` is matched against the action name.

Blocking every write route under `/v1/organizations/external_keys` takes a deny on these three actions:

```text
aws-external-anthropic:RegisterKey
aws-external-anthropic:UpdateKey
aws-external-anthropic:DisableKey
```

External key actions are account-scoped, so the statement uses `Resource: "*"`.